A drone-survey company is writing the ticket that asks its operations team to ready a cluster for `cma-sandboxes`, Anthropic's Helm chart that runs one sandbox per Claude Managed Agents (beta) session. The chart works on GKE, Amazon EKS, and other Kubernetes clusters, but the ticket has to list what must exist before installation.

Cluster-wide items:

- The Agent Sandbox controller from `kubernetes-sigs/agent-sandbox`; on GKE, this is the Agent Sandbox add-on.
- Nodes that run gVisor.
- A network plugin that enforces NetworkPolicy.

Items in the company's own namespace:

- Restricted Pod Security Standard labels.
- A Secret containing the environment ID and the environment key.
- The TLS certificate for the dispatcher, the component that claims work and starts pods.

GKE adds version and maintenance-exclusion requirements. The chart's install guide in the `anthropics/anthropic-cli` GitHub repository has steps for each kind of cluster.